Halfway through a set of hands-on lessons from Anthropic, a developer building a chess coaching app notices a mismatch. A lesson suggests one way of writing a prompt for Claude, and the reference page open in another tab appears to recommend something else. Her app uses one of Claude's latest models, and she has to pick one approach for its move explanations.

The lessons are the GitHub prompting tutorial at https://github.com/anthropics/prompt-eng-interactive-tutorial, an example-filled introduction to prompt engineering fundamentals. It was written for Claude 3 models, and the rule for conflicts is explicit: where the tutorial and "Prompting best practices" differ, follow "Prompting best practices". That page is the living reference and holds the model-specific tuning guidance for Claude's latest models. She can finish the tutorial for its fundamentals and use the best practices page's version in the chess app's prompt.